A team building a legal-drafting assistant wrote a small helper that assembles Claude API model names from three fields: family name, first version number and second version number. It produces `claude-opus-4-8` correctly. Now they want to add Claude Opus 5 and are unsure what belongs in the last field.

Nothing belongs there. Model IDs from the Claude 4.6 generation onward use this format, where the brackets mark a segment that is not always present:

```text
claude-{name}-{major}[-{minor}]
```

Major-version releases omit the minor segment altogether. Claude Opus 5 is `claude-opus-5`, and Claude Sonnet 5 is `claude-sonnet-5`, with no trailing zero or other placeholder. The helper needs to treat the minor version as optional, dropping both the number and the hyphen before it when the release is a major version.